**Why MCP endpoints for the Claude Office add-in need `https`**

Because the page of the Claude for M365 add-in loads over `https`, the browser refuses to let it send requests to an MCP server over plain `http`. An admin who deploys the add-in through Amazon Bedrock, Google Cloud Vertex AI, Microsoft Foundry, or an LLM gateway should therefore make the MCP endpoint available over `https` and list that `https` address. A connector still pointing at something like `http://tools.example.com/mcp` has the `http` address problem, and its requests are blocked.